**Q: I'm new to the Claude API and saw that it can retry refused requests on the server. How do I know whether that's the right fit for my app?**

That feature is server-side fallback, a beta on the Messages API (`server-side-fallback-2026-07-01`) that reruns a refused request on another model within the same call. Four situations point to it:

1. You want a single request to yield an answer even when the first model declines.
2. Maintaining a current list of fallback models is work that you'd rather skip. Setting `fallbacks` to `"default"` uses Anthropic's recommendation.
3. You have tested a particular model and want that one to take over, so you name it in `fallbacks`.
4. Your code calls the API over raw HTTP, or it is written in a language that has no SDK.